"An honest gap with a fix is more useful than a confident fake number." When Claude cannot trace revenue to a campaign, that principle means stating what is known (spend, lead count, cost per lead), saying why the rest is missing, such as a CRM that doesn't record the source of closed deals, and suggesting a remedy like enabling source tracking. The principle belongs to the gotchas file of the growth-pulse skill in Anthropic's small-business plugin.